**Q: How are the California deadline tables in the legal-clinic plugin laid out, and how much weight should a student put on them?**

The California plausibility-band file in the legal-clinic plugin (Claude for Law School Clinics, from Anthropic's claude-for-legal repository) has one row per deadline type that the clinic sees regularly. Each row gives a typical range measured from the triggering event, plus a Notes column that cites the governing rule so the student has somewhere to recompute against.

As for weight, the file calls each typical range "a plausibility window, not a holding." It also says local rules must always be confirmed, because the band file is "a plausibility check, not a substitute for the court's own rule." A student computes the real date from the governing rule and the court's local rules.